**Hidden for now, or gone for good?**

A solar-installer marketplace stores everything from its Claude organization's event stream in one table. Recording was switched off last week, and the developer is labeling the whole week as lost. The organization is enrolled in Access Transparency, whose events arrive through the Compliance API's Activity Feed alongside ordinary activity events.

The label is right for only part of the data. While the Compliance API is off, ordinary Activity Feed events aren't recorded and can't be recovered. Access Transparency events for an enrolled organization keep being recorded; they are just unreadable during that time. After the Compliance API is turned back on, the Activity Feed returns them.

The developer should therefore query `GET /v1/compliance/activities` after re-enabling, with a key that carries `read:compliance_activities`, and let the importer accept Access Transparency events from the off week while treating ordinary activity for that week as missing.